**Q: What sample queries should I show Claude in a question-to-SQL prompt? A concrete set to model mine on would help.**

The Claude Cookbook guide "Text to SQL with Claude" (September 23, 2024) gives `claude-sonnet-5-5` three few-shot examples (questions paired with their SQL) for a SQLite database with `employees` and `departments` tables. The first filters with `JOIN` and `WHERE`, the second averages over a `JOIN`, and the third sorts and limits:

```sql
-- List all employees in the HR department.
SELECT e.name FROM employees e JOIN departments d ON e.department_id = d.id WHERE d.name = 'HR';

-- What is the average salary of employees in the Engineering department?
SELECT AVG(e.salary) FROM employees e JOIN departments d ON e.department_id = d.id WHERE d.name = 'Engineering';

-- Who is the oldest employee?
SELECT name, age FROM employees ORDER BY age DESC LIMIT 1;
```

In the prompt, all three pairs go inside `<examples>` tags.